# Questions and answers: getting, changing and sharing a Claude Code mod

**What is a mod?**
It is a Claude Code plugin with an entry file, the hooks module, written in JavaScript or TypeScript. When events happen, Claude Code calls functions from that file.

**Do I have to write the code?**
No. Writing a mod yourself is one option and teaches you how a mod's code works. The other is to describe what you want in an interactive Claude Code session, with a request like `make a mod that shows the current git branch above the prompt`, and let Claude write it.

**What does Claude use to write it?**
Claude relies on `plugin-authoring`, a skill built into Claude Code. Asking for a mod can lead Claude to load the skill, and typing `/plugin-authoring` at the Claude Code prompt loads it directly.

**How do I change a mod that Claude wrote?**
Say what should be different. Should the transcript then show a line that opens with the mod's name and reports that the change didn't load, copy the line into your next message, which lets Claude see it, and request a fix.

**If I write one myself, how do I learn which events and methods exist?**
Claude Code writes type declarations beside your mod. Reading them and running `claude plugin validate` reveals the events and methods available in your version, along with what Claude Code reads from your code.

**How do I reuse or share a mod Claude wrote?**
After copying its directory to somewhere of your own, such as `~/mods/git-branch`, run `claude --plugin-dir ~/mods/git-branch` in your shell to start a session with it. Adding the mod to a marketplace lets other people install it.